Someone who wants Claude Code to use subscription authentication instead of a rejected API key can unset the `ANTHROPIC_API_KEY` environment variable and then run `/login`. Someone who wants to keep the key should check it for typos, verify in the Console that it hasn't been revoked, and, when an `apiKeyHelper` script supplies it, execute the script by hand to see that a valid key appears on stdout. The `/status` command shows the credential source in use. These are the recovery steps for the `Invalid API key` error.